**Here's my puzzle: my session has an ask rule for one exact shell command, but there's also a wider deny rule that covers it. Which one wins? And why did I just get a prompt for `which`, of all things?**

The deny rule wins. Claude Code 2.1.319 changed a session's exact Bash or PowerShell ask rule so that the command is refused, with no prompt, when a broader deny rule covers it. The narrower ask rule doesn't give you a chance to approve it.

The `which` prompt comes from a second change in the same release. The Bash tool now asks for permission before running `which` with flags outside a lookup/display set, so check which flags the command used.